**`parent_organization_settings_updated` (Compliance API activity)**

`parent_organization_settings_updated`, whose schema object is `ParentOrganizationSettingsUpdated`, is a compliance activity that the Claude API returns from `GET /v1/compliance/activities`. It records that a parent organization's settings were updated. The `parent_organization_id` string identifies the parent organization concerned, and the `updates` array lists the setting changes applied in that update. Every element of `updates` is one of four kinds:

- `Name`
- `ClaudeForIntuneBrowserSSOEnabled`
- `MicrosoftLoginDomains`
- `ComplianceKeysDisabled`